**Square-bracket placeholders in Claude Code skill frontmatter**

Square brackets display exactly as typed in the `description` and `when_to_use` fields of a Claude Code skill, which sit in the YAML frontmatter of `SKILL.md`. This makes `[branch]` a direct replacement for `<branch>`, whose angle brackets Claude Code shows as `&lt;` and `&gt;` in those fields.

```yaml
---
description: Summarize the changes on [branch]
when_to_use: The user wants an overview of [branch]
---
```

Both lines keep the placeholder inside the sentence, and each one displays `[branch]` unchanged.